**The manual path to a Claude Code self-hosted environment**

A self-hosted environment runs Claude Code cloud sessions on infrastructure that your organization operates, using runner processes that you deploy. The feature is in public beta on Team and Enterprise plans. Manual setup has four steps and moves between claude.ai and a terminal: create the environment on claude.ai, start a runner from a terminal on the host, check on claude.ai that the runner appears, and route a session to it. A person who received the secret from an Owner who already created the environment skips the first step and begins by starting the runner.

Creation happens on the **Cloud environments** page in admin settings (claude.ai/admin-settings/cloud-environments). Under **Self-hosted environments**, select **New**, give the environment a name, and select **Create**. The **New** button appears only after an Owner has turned on **Allow self-hosted environments**. The wizard's second step offers **Copy environment key**, which copies the environment secret; "environment key" is the admin UI's name for it. claude.ai displays this secret a single time, it expires 365 days after creation, and a lost one has to be replaced.

After a runner starts, the same admin page reflects it within a few seconds: the status moves from **No runners deployed** to **Healthy**. The runner itself is listed in the environment's **Activity** tab, in the **Runners** view.

The last step takes place at claude.ai/code. Start a session and choose the environment in the environment picker, which lists self-hosted environments next to Anthropic-hosted ones. The first test session should use either a public repository or one that the runner host can already clone by its HTTPS URL with no credential prompt.